**Q: Team plan Owner here. Can I stop members from disabling the Claude Science sandbox on our cluster?**

Yes. The sandbox limits which files and sites code can reach on a connected machine. By default, Team and Enterprise members who connect a machine with remote control (Claude Code 2.1.347 or later) can turn the sandbox off or allow Slurm jobs outside it. To block both, an Owner adds this in **Organization settings > Claude Code > Managed settings**:

```json
"remoteTools": { "allowWithoutSandbox": false }
```

Check your existing device configuration before you save. Settings saved on that page replace most Claude Code settings you deploy to devices, so copy those settings in as well.